**`target` and `issuer_id` in an EKS federation rule**

`target` names the Anthropic service account that matching tokens map to in a Workload Identity Federation rule, and `issuer_id` points to the registered federation issuer by its `fdis_...` ID. Around them sit `name`, `workspace_id`, `oauth_scope` and `token_lifetime_seconds`. The scope `workspace:developer` and the lifetime 3600 below are example values for an EKS workload calling the Claude API.

```json
{
  "name": "prod-inference",
  "issuer_id": "fdis_...",
  "match": {
    "subject_prefix": "system:serviceaccount:inference:inference-worker",
    "audience": "https://api.anthropic.com"
  },
  "target": { "type": "service_account", "service_account_id": "svac_..." },
  "workspace_id": "wrkspc_...",
  "oauth_scope": "workspace:developer",
  "token_lifetime_seconds": 3600
}
```